A developer at a real-estate firm wrote code to move a client's video appointment. The change request seems to succeed, yet there is no JSON in the reply for her code to read, and she suspects a bug.

The empty reply is expected. According to the rest-api skill of the Zoom plugin, a partner-built Claude plugin in anthropics/knowledge-work-plugins, a meeting is updated with `PATCH https://api.zoom.us/v2/meetings/{meetingId}`, and that call returns 204 No Content on success. For that reason the skill's Node.js `updateMeeting` function does not parse a body when the request succeeds. It ends by checking the status code:

```javascript
// PATCH returns 204 No Content on success
return response.status === 204;
```

The function therefore returns `true` for a successful update. The skill's `createMeeting` and `getMeeting` functions differ: both end with `return await response.json();`.